`--save-to <name>` is the tau2 flag that names a run's output, and it takes a slug, not a path. tau2 always writes to `data/simulations/<name>/results.json`, so passing a path repeats the directories:

```
--save-to sonnet_ton_ehigh_tr0                    # correct
--save-to data/simulations/sonnet_ton_ehigh_tr0   # double-nests
```

Anthropic's eval-audit-and-sweep skill builds the slug from the model, thinking setting, effort and trial, which lets reruns skip cells that are already complete.